A company building an interface that runs inside Claude's conversation can show its brand in three places: its content, its custom controls, and its accent colors. The app as a whole should still feel native to its surroundings, with accessibility standards upheld and the visual hierarchy kept consistent. This balance is the basic visual design principle for MCP Apps in Claude.